`ant auth status` shows which credentials the `ant` CLI (the Claude Platform's command-line tool) is using:

```sh
ant auth status
```

It is useful when several configurations are present, because `ant` ranks them. An API key in `ANTHROPIC_API_KEY`, an auth token or a profile named with `--profile` comes first. Google Cloud settings come next, then Claude Platform on AWS settings, and Microsoft Foundry settings yield to all of these.